**New models keep coming out and I never know whether to switch. Did Code with Claude have a talk on that?**

Yes. The Code with Claude London session called "Picking the right model" deals with this decision. It covers hands-on techniques for testing models and comparing them against your own use case, meaning the specific work you need a model to do. The stated aim is that you can make a confident call each time a new release ships. A recording is offered on the session's page on claude.com, at https://claude.com/code-with-claude/session/ldn-picking-the-right-model, through the "Watch recording" link.